`'high_risk'` and `'indeterminate'` are the values of `evaluation.evaluated_permission.reason_code` on Claude Managed Agents tool calls that the server denies under the `auto` permission policy. Such calls have `evaluated_permission === 'deny'` and never enter the confirmation flow. The agent receives an error tool result, and the session keeps running. A client cannot override the outcome by confirming: a `user.tool_confirmation` sent for one of these calls returns a 400.